**One node or all nodes for the `worker` pod?**

The `worker` service account in namespace `inference` needs a SPIFFE ID before its pods can use SPIRE tokens with the Claude API. For coverage of the whole cluster, the registration entry's parent should be a node alias. For one node, the parent is that node's auto-generated agent ID, which ends in the UID returned by `kubectl get node <node-name> -o jsonpath='{.metadata.uid}'`. Substitute that UID for `NODE_UID` in the `spire-server entry create` command:

```bash
spire-server entry create \
  -spiffeID spiffe://prod.example.com/ns/inference/sa/worker \
  -parentID spiffe://prod.example.com/spire/agent/k8s_psat/prod-cluster/NODE_UID \
  -selector k8s:ns:inference \
  -selector k8s:sa:worker
```